**Q: Weird one: a tester was already logged in to Claude, clicked our Linked billing link, and got a login prompt anyway. Did we break the session?**

A sign-in prompt alone doesn't indicate a fault in your integration. The approval page on `auth.claude.com` can ask a person to sign in again even though they're already signed in to a Claude account. It's a known part of the approval flow for Linked billing, the beta feature through which a customer's Claude organization pays for your app's Claude API usage.

Let your testers and support team know that the prompt can appear. The page offers only the organizations of the signed-in account, so the person should sign in with the account that has the Admin or Billing role in the organization to link.